Overnight dispatch at a recycling hauler depends on agents that assign pickup routes until 4 a.m., and the platform team has just finished an upgrade. The agents run in a self-hosted Claude Managed Agents deployment whose signed grants a Keycloak realm accepts. The team asks whether retesting is needed and whether it can overlap with dispatch.

The realm's tests are repeated after any upgrade, and they must run while no agent works. Three of the test changes can stop any agent, including the ones assigning real routes:

- changing the MCP server's URL in every scope's mapper
- changing the **Custom audience mapping** value on the deployment's client
- replacing the `jwt-claim-enforcer` executor's claim name with one that grants lack, such as `platform_test`

Role removal is the only change without that effect. The team schedules the full run for after dispatch ends, then deletes the test agent's user.